A data analyst preparing a long look back at error trends notices that his Sentry queries cover only two weeks unless he says otherwise. That matches the Sentry API reference in the sentry-api skill of Anthropic's claude-tag-plugins repository, which says most endpoints default to 14 days. There are two ways to set the time. `statsPeriod` is relative, with values such as `1h`, `24h`, `14d` and `90d`:

```
GET /api/0/organizations/{org}/events/?field=count()&statsPeriod=90d
```

The alternative is a `start`/`end` pair of ISO-8601 timestamps. The two are mutually exclusive, so a request uses one or the other, never both. Because `statsPeriod` has a cap and `start`/`end` unlocks ranges longer than it, the analyst should drop `statsPeriod` and pass `start` and `end` for his long range.